"Save changes" is preferred to "Submit" as a label because a call to action (CTA) should state exactly what happens when it is used. The example accompanies a wider default of writing interface text in the active voice. Claude gets both pieces of guidance from the frontend-design skill, which is the skill inside the Frontend Design plugin in Anthropic's claude-plugins-official repository.